After a working prototype took one afternoon, a new tech lead at a drone mapping company estimated two days to put Claude organization events beside the logs the operations team already searches. The prototype calls the right URL but settles nothing about how the pipeline runs.

A production Compliance API integration involves three design choices that are independent of the endpoints:

1. **Feed consumption.** The Activity Feed supports window polling, bounded by `created_at.gte` and `created_at.lt`, for scheduled stateless workers, or cursor-driven incremental reads for lowest latency when a cursor can be stored durably.
2. **Correlation.** Output is joined to the security information and event management (SIEM) system, for example by matching `actor.user_id` to the identity provider's stable user identifier.
3. **Long-term copies.** The team decides where activity and content live over time; the feed retains activities for 6 years.

Each choice belongs in the estimate as its own task.